**Exercise and solution: comparing a branch with a known commit in Claude Managed Agents**

*Task.* Using the Python SDK and Claude Managed Agents (beta, header `managed-agents-2026-04-01`), start two sessions on `https://github.com/org/repo`. The first must check out the `main` branch and the second a specific commit. Assume that `agent` and `environment` already exist. Then state what kind of token to supply and what to expect from reusing the repository.

*Solution.* A session mounts a repository through a `github_repository` entry in `resources`, and the optional `checkout` field selects the ref:

```python
session = client.beta.sessions.create(
    agent=agent.id,
    environment_id=environment.id,
    resources=[
        {
            "type": "github_repository",
            "url": "https://github.com/org/repo",
            "mount_path": "/workspace/repo",
            "authorization_token": "ghp_your_github_token",
            "checkout": {"type": "branch", "name": "main"},
        },
    ],
)
```

For the second session, repeat the call and replace the `checkout` value with `{"type": "commit", "sha": "..."}`, filling in the commit's SHA. In C# and Go the field is named `Checkout`.

*The token.* The `authorization_token` is what the session uses to clone the repository and to push to it, and it never appears in API responses. Supply a fine-grained personal access token restricted to the minimum permissions that the job requires. A token with broad access to your GitHub account is the kind to avoid.

*Reusing the repository.* Claude Managed Agents caches GitHub repositories, so sessions that come later and use the same repository start faster. Both calls in this exercise name the same `url`, which makes the second session a later use of that repository.